**Q: Do roles work the same way in Claude Console and Claude Enterprise? I'm documenting permissions for both.**

They differ in both structure and names.

In a **Claude Console organization** (for building with the Claude API), roles sit at two levels. Each member holds one organization role, such as admin or developer, plus a role in each workspace that the member can use. Someone with access to three workspaces therefore has one organization role and three workspace roles.

In a **Claude Enterprise organization** (for Claude apps such as claude.ai), each member holds one organization role, such as primary owner, organization owner, or user. Custom roles are connected to members through groups, which belong to the parent organization.